The On-Call Kit (anthropics/oncall-kit on GitHub) has a phased setup, and Phases 0–3 do not depend on Claude Tag, the @Claude that lives in Slack channels. A team member can run those phases from a local Claude Code session opened in the repo, before Claude Tag has been provisioned at all. The Claude Tag preparation is due before Phase 4.